An industry analyst comparing language models for security work has noticed that a model strong at one job may rank lower at another, and she wants evidence of any that holds up everywhere. Anthropic's case study on Semgrep, a cybersecurity company, reports such a result. Semgrep maintains its own task-specific evaluations to choose the best model for each security task, with tasks ranging from filtering false positives to generating accurate remediation guidance. Claude was unique in being a top-performing model, defined as top 3, across every single one of those evaluations. The claim is about consistency: a top-3 finish on every test, which is different from first place on every test. It reflects Semgrep's own evaluations, and the one Claude version the case study names is Claude 3.7 Sonnet.